**Q: TRES ledger says one thing, chain says another. I assume the TRES Finance plugin for Claude Code can only list those mismatches, not fix them?**

That assumption is mistaken. The plugin's `tres-recon-gaps` skill does three things with reconciliation gaps, which are the differences between the TRES ledger and on-chain balances: it queries them, displays them and resolves them. The skill renders an interactive HTML dashboard, and that dashboard comes with two kinds of action, plug-once and auto-fill. Resolution is part of the skill's stated job, and the TRES Finance plugin's folder listing labels it "Reconciliation gap resolution".